One model, `claude-fable-5-2` (Claude Fable 5.2), is preferred for new Claude API work over two older releases from different lines. A developer planning a new feature who mentions "fable 5" or "mythos 5" should hear that preference. The older releases have not gone away, though: Claude Fable 5 is still served as `claude-fable-5`, and Claude Mythos 5 as `claude-mythos-5`.